**`maxBudgetUsd` across streamed messages**

`maxBudgetUsd` (Python: `max_budget_usd`) is the Claude Agent SDK's cap on estimated spend, and with streaming input it is measured against a total that keeps accumulating across messages. Once spend reaches the cap, later messages in the same conversation end with the `error_max_budget_usd` result. Running `/clear` starts the budget over. The max-turns count behaves differently, since it starts over on the new turn that Claude Code begins for a queued message.